Customers sometimes settle a bill in cash, with a check, through a bank transfer or on a different terminal instead of through the GoHighLevel invoice itself. The invoice then needs a note showing the money arrived, whether it covered the whole amount or only some of it. In MakeBox's Invoices & Payments for GoHighLevel plugin for Claude, that note is added by `record-payment`.